A developer at a bike-rental shop has built a small booking form meant to appear inside a chat with Claude. In Claude Desktop it shows up as an empty box, and the app's console reports nothing.

The form is an MCP-app widget, an interactive piece of UI rendered inline in chat. The `build-mcp-app` skill in Anthropic's `mcp-server-dev` plugin has a reference file, `iframe-sandbox.md`, on this situation. Widgets run inside a sandboxed `<iframe>` in the host, such as Claude Desktop or claude.ai, and the sandbox and Content Security Policy (CSP) attributes lock down what the widget can do. According to the reference, every problem it lists was observed failing with a silent blank iframe until the fix was applied. The error appears only in the iframe's own devtools console, never the host's, so that console is where the developer should look.